# Worked example: rolling a new offline Claude Desktop package out to Windows

An administrator manages Windows x64 devices that run Claude Desktop on third-party (3P). Some have never had the app, and others carry the standard package.

She starts on a connected machine by finding out which version is current. The fixed URL `https://claude.ai/api/desktop/win32/x64/offline/latest/redirect` redirects to the newest version whose rollout has completed. A `GET` request that stops at the redirect returns a `Location` header containing the version number. She notes the number, downloads the `.msix`, and brings it inside the network.

Next she splits the fleet. Devices without the app get the package provisioned for all users. Devices with the standard package go through the replacement procedure, which opens with an inventory in an elevated Windows PowerShell session:

```powershell
Get-AppxPackage -AllUsers -Name Claude
Get-AppxProvisionedPackage -Online | Where-Object DisplayName -eq 'Claude'
```

On her first device, the output shows a single installed package. It is provisioned, and its `Version` is older than the offline package. In this case she removes nothing. She asks each signed-in user to select **☰ > File > Exit** in Claude Desktop, backs up every user's data, and provisions the offline package:

```powershell
Add-AppxProvisionedPackage -Online -PackagePath <path to offline .msix> -SkipLicense
```

A user who stayed signed in reports that the version hasn't changed. That is expected, because users get the new version after they next sign in to Windows. Had the inventory shown the same `Version`, or several packages, these steps wouldn't have applied.